**`0x01` field reference**

`0x01` is the schema-version byte of a leaf version in the Access Transparency transparency log, a beta feature of the Claude Compliance API. A leaf is the log's entry for one event. This version defines 11 fields, all required, and has no optional field:

- `id`, `type`, `created_at`, `accessed_at`
- `organization_id`, `organization_uuid`, `workspace_id`
- `accessor_department`, `reason_code`
- `actor`, containing `type` and `email_address`
- `resource_details`, containing `type`, `id`, and `parent`

The nested keys are not counted separately, so `actor` and `resource_details` are one field each.